**What does Willow actually do with AI agents? It keeps coming up as a Claude integration.**

Willow is a platform for governing AI agents. It gives every AI agent an identity, grants that agent permissioned access to the right tools and skills, and keeps a full audit trail. Its link to Claude is an integration with the Claude Compliance API, the interface that security and compliance platforms use to monitor Claude activity. Through that integration, Willow applies the same governance to Claude usage, so a security team can see and control agent activity across the organization. The Compliance API is available to Claude Enterprise plans and Claude Platform customers, and Willow has a setup guide for the integration.